# Fixing AADSTS9010010 for a managed MCP server in Claude Desktop

Error AADSTS9010010 from Microsoft Entra ID is the case of an identity provider rejecting the OAuth `resource` parameter. Claude Desktop v4.29.0 (2026-10-27) added a setting for it on remote MCP server entries. Three things must be in the entry, or the server is not loaded: a client ID, a scope naming the API, and exactly one sign-in server (a tenant ID, a single authorization server, or an authorization URL and token URL). With those present, set `omitResource` inside the `oauth` of the `managedMcpServers` entry:

```json
"omitResource": true
```